# OAuth Client Fields for Managed MCP Servers in Claude Desktop

A managed MCP server is one that an administrator adds for Claude Desktop users on the **Connectors** page of the Enterprise Admin Console (claude.ai → **Organization settings**, under **Desktop 3P**). A remote server that uses OAuth signs each user in at its identity provider, the OAuth service that the server's vendor runs.

The detailed OAuth fields, such as **Client ID**, **Client secret**, **Authorization server**, **Scope** and **Tenant ID**, are visible only after the server's **OAuth** menu is set to **Bring your own client**. **Client ID** holds the client ID from the client that the administrator registered at the identity provider.

Some identity providers also require the client's secret, and two fields can supply it. **Client secret** is for a Google Desktop-app client, whose secret begins `GOCSPX-`. **Client secret helper script** works with any identity provider and takes the full path of a script on the device. An entry should use one of the two. If a configuration file sets both, the script wins.

Either way of supplying a secret makes **Authorization server** mandatory. The field is also required with **Auto-connect with your identity provider**. With **Omit resource parameter** or **Auto-connect** it is required as a single entry, unless **Tenant ID** is set or both **Authorization URL** and **Token URL** are set. In every other case it is optional and pins sign-in to a known issuer.

The value is a JSON array containing the authorization server's `issuer`, copied exactly as that server's metadata states it. For Google it has no trailing slash:

```json
["https://accounts.google.com"]
```